Priya manages a dental office and uses Claude for scheduling notes during the week. On weekends she books hikes, orders groceries and buys concert tickets, and she wondered whether Claude could link up with any of the apps she uses for those things.

An entry in Anthropic's Claude changelog answers her question. Titled "Fifteen everyday apps now connect to Claude," it announced that connectors now reach apps people use outside work. A connector is the link through which a service is connected to Claude. The entry highlights AllTrails, Instacart, Spotify and Uber, along with eleven more apps, and says they can be connected on every plan. For Priya, this means Claude connectors extend to her personal apps, with fifteen everyday apps covered by that announcement.